**Annotated request trace: paging through effective spend limits**

The trace below comes from a raw HTTP client of the Spend Limits API, available to Claude Enterprise organizations. Every call carries an Enterprise Admin API key in `x-api-key` and the `anthropic-version` header, which is needed on each request and not just the first. The key has the `read:spend_limits` scope.

```text
1. GET /v1/organizations/spend_limits/effective?limit=20
```

The endpoint lists current members, one row each, with the effective spend limit, the `source` level it was resolved from, and `period_to_date_spend`. This response has up to 20 rows and `"next_page": "page_..."`.

```text
2. GET /v1/organizations/spend_limits/effective?limit=20&page=page_...
```

The cursor is opaque, so the client copies it into `page` without editing or interpreting it. `GET /v1/organizations/spend_limit_increase_requests` pages the same way.

```text
3. GET /v1/organizations/spend_limits/effective?limit=20&page=page_...&user_ids[]=user_01AbCdEfGh&user_ids[]=user_01JkLmNoPq
```

Here a user typed a filter while the listing was in progress. The bracket syntax is right: a multi-value parameter repeats its name with `[]` once per value. The cursor is wrong, because it was issued without that filter. The result is a 400 reading "cursor does not match current query parameters". Changing `period[]`, `status[]` or `actor_ids[]` mid-sequence fails in the same manner.

```text
4. GET /v1/organizations/spend_limits/effective?limit=20&user_ids[]=user_01AbCdEfGh&user_ids[]=user_01JkLmNoPq
```

Dropping `page` starts a new sequence from the first page. When a response returns `next_page` as `null`, the listing is complete.

The error in call 3 used the standard Claude API error shape. For an error that needs Anthropic support, the value to quote is the `request_id` in the response body.